Security responsibilities in self-hosted Claude Managed Agents start from the model written for self-hosted sandboxes, the option where you run the tool workspaces and Anthropic runs the service. That model assigns certain duties to Anthropic. When you host the service too, those duties become yours. They include securing the server, hosting memory stores, and detecting unusual usage, along with anything else the model places on Anthropic's side.